"The helper model's bill will be covered by shorter runs," wrote a developer of hive-tracking software for beekeepers in her budget for a two-model coding agent.

That design is an advisor pairing, in which an executor model works the task and consults an advisor model. The offset varied on Anthropic's internal agentic-coding benchmark. In August 2026, a Claude Opus 5 executor with a pre-release Claude Fable 5.1 advisor spent $1.26 USD less per attempt than Claude Opus 5 alone at its default effort, while consultations cost $2.47 USD, so about half was repaid. In September 2026, a Claude Opus 5.5 executor at `high` effort with the released Claude Fable 5.1 spent $1.36 USD against $1.38 USD alone at `high`, while consultations cost $1.55 USD.

With Claude Opus 5.5, she should budget consultations as an almost entirely added cost, and record executor and advisor spending separately.